**Turning off zoom and caching the computer use definition**

*My desktop sandbox can only take full screenshots, so I never built the zoom action. I'd also like prompt caching on the tool definition. How do I write that for Claude's computer use tool?*

Both settings go on the `computer_toolset_20260801` entry in the `tools` array of your Claude API request:

```json
{
  "type": "computer_toolset_20260801",
  "configs": {
    "zoom": { "enabled": false }
  },
  "cache_control": { "type": "ephemeral" }
}
```

The `configs` object withholds the `zoom` member tool, which is enabled by default. Withholding it is better than leaving it on and answering with errors. The `cache_control` value places a prompt caching breakpoint at the toolset definition. The remaining 16 members, such as `screenshot` and `left_click`, keep their default settings and stay available.